**What credential do I ask for to call the Plugins API, and from whom?**

*I've used the Claude API for years, but this is my first Claude Enterprise admin integration. I need to read and publish plugins.*

Ask your organization's primary owner. The Plugins API requires an Enterprise Admin API key, which is a scoped key that the primary owner creates. Tell them which scopes you need:

- `read:plugins` is accepted by the `GET` endpoints.
- `write:plugins` is accepted by the `POST` and `DELETE` endpoints.

Reading and publishing calls for both. Some endpoints accept other scopes too.

Check eligibility before you ask. The Plugins API is available only to Claude Enterprise organizations. Claude Platform (Claude Console) organizations and organizations with HIPAA readiness enabled cannot use it.